# Timeline: The Last Three Phases of `/feature-dev`

The Feature Development Plugin's `/feature-dev` command (anthropics/claude-plugins-official) orders its work as Discovery, Codebase Exploration, Clarifying Questions, Architecture Design, Implementation, Quality Review and Summary. The first four phases carry out the front half of its approach: understanding the codebase deeply, asking about everything underspecified and designing elegant architectures. This timeline follows the instructions given to Claude from the fifth phase onward.

**Phase 5: Implementation**
1. Wait for explicit user approval, without which the phase must not begin.
2. Read all relevant files that earlier phases identified.
3. Build the feature according to the architecture that was chosen.
4. Keep strictly to the codebase's conventions.
5. Produce clean, well-documented code.
6. Update the todos as work advances.

**Phase 6: Quality Review**
1. Start 3 code-reviewer agents in parallel. One covers simplicity, DRY ("don't repeat yourself") and elegance, another covers bugs and functional correctness, and the third covers project conventions and abstractions.
2. Merge their findings and single out the highest-severity issues worth recommending for a fix.
3. Show the findings to the user and ask whether to fix now, fix later or proceed as-is.
4. Handle the issues according to that decision.

**Phase 7: Summary**
1. Mark every todo complete.
2. Report what was built, the key decisions made, the files modified and suggested next steps.

The user controls two points in this stretch: approval opens Phase 5, and the decision in Phase 6 settles what happens to the reviewers' findings.